Stepping away does not pause the work, and a phone is enough to steer it. Anthropic described both capabilities when it announced, on September 17, 2026, a beta for select Pro and Max users in which Claude scopes, runs, reviews, and assembles a task. That beta was the redesigned projects feature in Claude Code.